Claude Opus 5.6, 5.5, 5, 4.8, 4.7 and 4.6 are the six Opus models with threshold compaction on Claude Models on Google Cloud (Google managed) and Microsoft Foundry (hosted on Anthropic). The Sonnet side has four: Claude Sonnet 5.6, 5.5, 5 and 4.6. On both platforms the feature, which automatically summarizes older context at a token threshold, is a beta available through the Messages API.